The MCP Progressive Disclosure Working Group, part of the Model Context Protocol (MCP) community, works in three ways. It documents the diverse requirements of clients, servers and gateways. It supports reference extensions that implement varied strategies for organizing primitives such as Tools and Prompts. It feeds its recommendations into the SEP process, the route that proposed protocol changes follow. The group does this rather than picking a single canonical pattern early.